A legal operations manager is tracking 35 closing items across regulatory filings, consents and corporate deliverables. Scrolling through tables to see who owes what has become slow.

For a list that size, the closing-checklist skill in Anthropic's claude-for-legal corporate-legal plugin tells Claude to offer a dashboard. The trigger is a checklist with more than about 10 items, or any time the user asks, so a manager with a shorter list can request one too.

The offer is shaped for closing work and has three parts:

- Counts by status: done, in progress, not started and at risk.
- A critical-path view grouped by workstream, the critical path being the items that push the close date if they slip.
- A sortable grid with item, owner, due date and days-to-due.

The general rules for the offer sit in the plugin's CLAUDE.md under `## Outputs → Dashboard offer for data-heavy outputs`.